**Changing a Workspace through `claude.googleapis.com`**

An organization on Google Cloud (Anthropic managed) edits a Workspace by placing the standard Claude API path, `/v1/organizations/workspaces/{workspace_id}`, behind a Google Cloud prefix. That prefix consists of the project, the location `global` and `claudeOrganization/invoke`, in that order. A rename looks like this:

```bash
curl https://claude.googleapis.com/v1/projects/$ANTHROPIC_GOOGLE_CLOUD_PROJECT/locations/global/claudeOrganization/invoke/v1/organizations/workspaces/$WORKSPACE_ID \
    -H 'Content-Type: application/json' \
    -H 'anthropic-version: 2026-10-21' \
    -H "Authorization: Bearer $(gcloud auth application-default print-access-token)" \
    -d '{"name": "Workspace Name"}'
```

This is the Google Cloud form of the Update Workspace endpoint.